**After our backend condenses old turns into a summary, the Claude API rejects the surviving thinking blocks. If I get rid of them, does Claude lose those turns entirely?**

Claude keeps the turns. Only their thinking goes, and the model still reads each kept turn without it.

The rejection comes from the prefix check on models with preserved thinking, such as Claude Sonnet 5.5: thinking in a kept turn fails once the messages it followed have been summarized or cut by your code. You have two ways out. One is to remove that thinking from the kept turns yourself before sending. The other is to send `"drop_block"`, which relies on the `thinking.block_binding` setting and the `thinking-binding-controls-2026-08-01` beta in the `anthropic-beta` header.